Before asking Claude to build a reusable package of design standards, or expecting Claude to apply one to a dashboard or slide deck, a user needs to check one setting. Claude has the ability to create and use these packages, called Skills, only when code execution and file creation is switched on. The place to verify it is Settings > Capabilities > Skills, and the requirement covers both making a new Skill and using an existing one.